**The Unlinked status after you unlink a customer**

**Unlinked** is the status that a customer's user profile shows in the Claude Console once its connection has ended. In Linked billing, part of Claude Platform OAuth (beta), the user profile is the record that you created in your organization to link the customer, and unlinking doesn't delete it. The ended connection's OAuth tokens stop working, so you can delete them from your secret store.